**What does it cost to run Claude smart reports during the beta, and is there a cap?**

During the beta, each organization can run up to 10 smart reports a month at no charge. Anthropic set out those terms when it announced the beta for Claude Enterprise plans on September 10, 2026. Smart reports are admin-requested reports on the work getting done with Claude, what it costs and where sessions run into friction. The allowance of 10 is stated per organization, so an organization that runs one report for each of six teams in a month has four left. Both the figure and the no-charge terms are tied to the beta period.